**Q: What keys should my parser expect at the top level when a spend limit increase request lookup succeeds?**

Anthropic's example 200 response for the Claude API's beta Get Spend Limit Increase Request endpoint (`GET /v1/organizations/spend_limit_increase_requests/{spend_limit_increase_request_id}`) has ten top-level fields: `id`, `actor`, `created_at`, `period`, `resolution`, `resolved_at`, `resolved_by`, `spend_summary`, `status` and `type`. The `type` field is set to `"spend_limit_increase_request"`. Four of the ten are nested objects in that example, namely `actor`, `resolution`, `resolved_by` and `spend_summary`, and the other six are strings. The example shows an approved request, so it illustrates the shape of a `BetaSpendLimitIncreaseRequest` in that one state.